**Q: Our shared helper for creating agent environments only passes a name and the cloud type. I assumed the default would be the safe one. Should I change it?**

Yes, change it. In Claude Managed Agents (beta), an environment create request that omits `networking` might get `unrestricted` networking, so omission is not a safe default. Set `networking` in every create request. The field is spelled `Networking` in the C# and Go SDKs.

The recommended type is `limited`, with only the hosts the agent needs in `allowed_hosts`. In the Python SDK, the `config` your helper passes to `client.beta.environments.create` would look like this:

```python
config = {
    "type": "cloud",
    "networking": {
        "type": "limited",
        "allowed_hosts": ["help.example.com"],
    },
}
```

Replace the example host with the ones each agent uses.